The Autonomous Coding Agent Demo from Anthropic's claude-quickstarts repository is launched by running `autonomous_agent_demo.py` with Python and passing a project directory through `--project-dir`. A second form of the command adds `--max-iterations 3`, which limits the number of agent iterations and is meant for testing.

```bash
python autonomous_agent_demo.py --project-dir ./my_project

python autonomous_agent_demo.py --project-dir ./my_project --max-iterations 3
```